**Q: An admin deleted a role's Slack channel assignment. I figured that removing the list lifts the restriction, so holders of the role can configure Claude in any channel. Correct?**

It works the opposite way. Once an org owner or admin removes an RBAC (role-based access control) role's channel assignment, the role reverts to granting zero channels. The Compliance API activity feed (`GET /v1/compliance/activities`) records that removal as `ccr_role_channel_assignment_deleted`.

The companion type is `ccr_role_channel_assignment_updated`. It is emitted when an org owner or admin sets or replaces the list of Slack channels that the role's holders may configure through the delegated Claude-in-Slack channel-manage surface. Both a first-time list and a replacement list appear under that one type.